Pressing Cmd+K, or Ctrl+K on Windows and Linux, opens Search in Claude's new look. People who prefer to click will find the same feature at the bottom of the sidebar. The new look is a redesigned layout in beta for Claude on the web and Claude Desktop, and Free, Pro, Max and Ultra accounts are getting it gradually.